**Saved without complaint, refused at session creation**

A multiagent coordinator in Claude Managed Agents (beta) can be stored successfully and still trigger a 400 validation error when a session is created for it. One cause is a `model` override in the session-create request that alters an inference geography pin, so the coordinator and its roster (the agents it delegates to) no longer agree. Saving an agent with disagreeing pins returns the same status. In both cases, inspect `model.inference_geo` on each agent, then make every value equal or remove them all.